**Can a trusted organization's key stay in the sandbox for good?**

*Our admin added a partner team's organization under "Trusted organizations for sandboxes" in the Claude Console. I take that to mean their API key can live in our `limited` Managed Agents sandbox permanently and needs no cleanup. Right?*

That's a misreading. In Claude Managed Agents (beta), trusting an organization lets its access tokens and API keys work in your sandboxes, and the main migration out of `limited` cloud sandboxes leaves those keys where they are. They should still go afterwards. Schedule a separate cleanup in which you move the remaining Claude API calls made with the trusted organization's keys out of the sandbox and then remove those keys. The same cleanup covers keys from the organization that runs the session.